`setup_anndata()` is the scvi-tools function that registers an AnnData object's data for a model. In the basic call for scVI, `layer` names the layer that holds raw counts. Adding `batch_key` points to the batch column in `adata.obs`. The scvi-tools skill in Anthropic's Bio-Research plugin shows both forms in its data preparation reference:

```python
scvi.model.SCVI.setup_anndata(adata, layer="counts")

scvi.model.SCVI.setup_anndata(adata, layer="counts", batch_key="batch")
```